The director of a small research institute wants to see how many tokens two grant teams used inside their claude.ai Projects, without the rest of the staff's usage mixed in.

The `claude_project_ids[]` filter of the Claude API's beta endpoint `GET /v1/organizations/analytics/usage` restricts results to specific claude.ai Projects. It takes Project IDs, for example `claude_proj_...` or `chan_...`, and matches them exactly. Usage outside a Project never matches, so a researcher's chats outside those Projects stay out of the total.

```
GET /v1/organizations/analytics/usage?starting_at=2026-03-01T00:00:00Z&claude_project_ids[]=claude_proj_...&claude_project_ids[]=chan_...
```

Adding `group_by[]=claude_project_id` gives per-Project values, but then the date-range limit can be lower than 31 days and `ending_at` can be required. The call needs an API key with the `read:analytics` scope or an Admin API key, and it returns a 400 for organizations with HIPAA readiness enabled.